# Worked example: tracing mode notices across a session

`ModeAgent` is the Python class in Anthropic's orchestration-mode example for the Claude API, run with `claude-opus-5-6`. It tells the model whether to fan work out to subagents by default, using mid-conversation system messages (role `system`, inside `messages`, on models and platforms that support them). The three messages are `MODE_ENTER` (full text), `MODE_REFRESH` (one line) and `MODE_EXIT` (exit notice). For this trace, suppose `TURNS_BETWEEN_REFRESHERS` is 3.

```python
agent = ModeAgent(MODEL)                    # mode_on defaults to True
agent.turn("Review the parser.")            # 1
agent.turn("Review the tests.")             # 2
agent.set_mode(False)
agent.set_mode(True)
agent.turn("Review the CLI.")               # 3
agent.turn("Review the build script.")      # 4
agent.set_mode(False)
agent.turn("Summarize briefly.")            # 5
```

Turn 1 carries `MODE_ENTER`, which resets the counter to 0; the turn then increments it to 1. Turn 2 owes nothing and raises it to 2.

Neither `set_mode()` call between turns 2 and 3 sends a request. The first queues an exit notice, since the mode has been announced, and the second cancels it. Turn 3 therefore carries no system message and leaves the counter at 3.

On turn 4 the threshold is met, so `MODE_REFRESH` goes out and the counter resets. The final `set_mode(False)` queues a notice, and turn 5 delivers `MODE_EXIT`. Had the mode been switched off before turn 1, no exit notice would have been queued, because nothing had been announced.

The counter tracks user turns rather than API calls. One `turn()` may make several calls: it appends `response.content` as an assistant message after each and calls again on `stop_reason` `pause_turn`. It hands back the joined text blocks once a response has no `tool_use` blocks, or stops for a reason other than `tool_use` or `max_tokens`.